**Q: If all my QuickDesign segments came out of Seedance, I can just stream-copy them together with ffmpeg, correct?**

Correct. The last step of the QuickDesign skill's voice-continuity workflow, which keeps one voice across a multi-segment video, joins the segments with `quickdesign video concat` or with `ffmpeg -c copy`. Either works because every segment in this workflow is a fresh Seedance 2.0 R2V (reference-to-video) output, so all of them share the same codec, resolution and audio parameters. That covers segment 1, generated with native audio, and the later segments, generated with segment 1's audio passed as `--reference-audio`.